**MLflow Skills: an overview**

MLflow Skills is a plugin listed in the Claude marketplace. It supplies skills for tracing, evaluating and improving AI agents with MLflow, an open-source platform for observability and evaluation. With the plugin, a developer can instrument, trace, evaluate and improve an agent directly from Claude Code. MLflow 3.8+ is required.

The plugin is organized around what its marketplace listing calls the full agent improvement loop, which has five stages:

instrument → trace → evaluate → iterate → validate

To instrument an agent is to add tracing to its code. A trace is the record of what the agent did during a run. Evaluation assesses the agent's behavior, iteration changes the agent in response, and validation checks the result of the change.

According to the listing, 11 specialized skills cover this loop. Their range begins with adding tracing to code, continues through systematic evaluation, and ends with targeted issue fixing backed by regression tests.

A user does not have to pick among these skills by hand. MLflow Skills includes a dispatcher skill, which automatically routes each MLflow request to the right specialist. The developer asks Claude to work with MLflow in natural language, and the plugin sends the request to the appropriate skill.